**Code review question: a teammate sets `thinking` and `tool_choice` only on the first request of our Claude message thread. Is that enough?**

No, those two are fixed fields. On a message thread (beta, header `message-threads-2026-08-12`), every request must send the fixed fields with the same values as the create request:

- `model`, `tool_choice`, `thinking`, `context_management` and `output_config`
- `mcp_servers`, apart from each server's authorization token
- the `skills` in `container`
- the top-level `cache_control`
- the set of betas in the `anthropic-beta` header

A different value gets a 400 error with the code `thread_fingerprint_mismatch`, and the error message names the fields that differ. Your teammate may be thinking of `system` and `tools`, which follow the opposite rule: they go on the create request only.